**Working with images and videos from Claude**

Someone who wants to manage, transform and deliver images and videos while using Claude can find a marketplace listing aimed at that job. Its tagline states the purpose directly: "Manage, transform and deliver your images & videos." That listing belongs to the Cloudinary connector, found at claude.com/marketplace/plugins/cloudinary-connector in the Claude marketplace, and it can be added to Claude through the option labeled "Add to Claude."